**A weekly job that breaks on its sixth run**

Consider a script that calls the Claude API every seven days and always passes the sandbox ID saved from its first run. The runs through day 28 fall inside the allowed window, while the run on day 35 gets an error, because code execution containers expire 30 days after they are created and cannot be brought back. Dropping the `container` parameter yields a fresh one, as in this Python SDK call:

```python
import anthropic

client = anthropic.Anthropic()

response = client.messages.create(
    model="claude-opus-5-6",
    max_tokens=4096,
    messages=[{"role": "user", "content": "Write a random number to '/tmp/number.txt'"}],
    tools=[{"type": "code_execution_20250825", "name": "code_execution"}],
)
```